**Confirming that the MCP Registry publisher is installed**

After installing the MCP Registry's publishing CLI from a binary or with Homebrew, you can confirm that it works before publishing a Model Context Protocol (MCP) server. Seeing the usage pattern `mcp-publisher <command> [arguments]` followed by the available commands means the installation succeeded, and that output comes from this command:

```bash
mcp-publisher --help
```

For details on a single command, put its name before the flag, in the form `mcp-publisher <command> --help`. The Registry itself is still a preview service.